**What `Concurrent subagent limit reached` means (Claude Agent SDK)**

A `tool_result` block carrying `Concurrent subagent limit reached` signals that Claude Code declined to start one more subagent because the maximum number were already running. The application sees the block in its message stream, and Claude gets it as the result of its Agent tool call. Without configuration, the ceiling is up to `64` simultaneous subagents. The variable that sets it is `CLAUDE_CODE_MAX_CONCURRENT_SUBAGENTS`, given through `env`, here in TypeScript:

```typescript
env: {
  ...process.env,
  CLAUDE_CODE_MAX_CONCURRENT_SUBAGENTS: "5",
},
```

Releases before Python SDK v0.2.127 and TypeScript SDK v0.3.219 may lack some subagent limits or use different defaults.